A market analyst's research bot searches the web and opens pages. He wants it to open the search hits but not follow links found inside the pages it has opened.

In the Claude Messages API, the web fetch tool's `url_sources.server_tool_results` field determines which server tools' results supply fetchable URLs. It takes one of four forms: `all`, `none`, an `only` list, or an `except` list, where the lists name server tools declared in `tools`. Only results from `web_search` and `web_fetch` ever contribute, so naming another server tool adds no URLs. He lists the search tool alone:

```json
"tools": [
  {"type": "web_search_20260318", "name": "web_search"},
  {
    "type": "web_fetch_20260318",
    "name": "web_fetch",
    "url_sources": {
      "server_tool_results": {
        "type": "only",
        "tools": [{"type": "tool_reference", "name": "web_search"}]
      }
    }
  }
]
```

Client tool results and user messages have their own fields, `client_tool_results` and `user_input`.